A bus operator's fleet-maintenance system converts mechanics' free-text notes into records with fixed fields. The company's Claude organization uses customer-managed encryption keys (CMEK), and a developer plans to have the API enforce the record's schema on Claude Fable 5.2.

That enforcement is the structured outputs feature, and in a CMEK organization it isn't available for Claude Fable 5.2 or Claude Mythos 5.2. Claude Fable 5.1 has the same restriction. Both forms of the feature are covered: strict tool use, turned on with `strict: true`, and JSON outputs, requested with `output_config.format`.

In this organization, the developer removes either setting from any request that carries it. The schema check moves into the maintenance system's own code, which validates what the model returns before a record is saved.